While writing type definitions for a warehouse inventory bot's streaming client, an engineer spots what looks like a bug. A tool call's input starts out as an object, yet every update to it is a string. She drafts a workaround that tries to merge each string into the object.

The workaround is unnecessary, because the mismatch in streamed tool use on the Claude Messages API is intentional. The `content_block_start` event for a `tool_use` block contains `input: {}`, and that empty object only marks the block's slot in the content array. The value itself is built from the `partial_json` strings carried by the `input_json_delta` events that follow.

She can therefore treat the two as separate things: leave the empty object alone, concatenate the strings in a buffer, and parse that buffer on `content_block_stop` to obtain the real input.